**Q: I've been treating every Zoom Phone block-rule scope as needing `:admin` or `:master` on the end. That holds for rules on a single extension too, doesn't it?**

It doesn't. In the granular OAuth scopes reference of the partner-built Zoom plugin in anthropics/knowledge-work-plugins, the extension-level inbound block rule scopes appear with no suffix as well as in `:admin` and `:master` variants. Adding an extension's rule uses `phone:write:extension_inbound_block_rule`, deleting one uses `phone:delete:extension_inbound_block_rule`, and listing an extension's rules uses `phone:read:list_extension_inbound_block_rules`. Each therefore has three listed forms. Your assumption does fit the account-level rules: scopes such as `phone:write:inbound_block_rule` are listed only as `:admin` and `:master`.